**Who can change how long Claude Tag sessions last**

An IT coordinator named Devon was asked to shorten how long Claude's idle Slack conversations stay on record. He can see the saved number of days in the admin settings but can't change it.

The value is the **Retention period for Claude Tag sessions**, an Enterprise plan setting that deletes inactive sessions from Claude's work in Slack threads, channels, and direct messages. Two kinds of people can set it: an Owner, and a member whose custom role sets **Privacy** to **Can manage**. Devon's custom role sets **Privacy** to **Can view**, which shows the saved period and nothing more.

Either an Owner makes the change, or Devon gets a custom role with **Privacy** at **Can manage**. Custom roles are at https://claude.ai/admin-settings/roles, and the period is under **Organization settings > Data and privacy**.